A receipt printer at a noodle bar adds a one-line fortune that Claude writes on demand. The Bash script behind it takes whatever comes first in the reply and sends it to the printer, and a reviewer asks what guarantees that the first item is printable words.

The Claude Messages API returns `content` as an array of blocks, each labeled with a `type`. Selecting by that label makes the script's intent explicit. This `jq` filter returns the text of the first text block:

```bash
fortune=$(echo "$response" | jq -r 'first(.content[] | select(.type == "text")).text')
```

Here `response` holds the JSON captured from a non-streaming cURL call. `.content[]` walks the array, `select(.type == "text")` keeps text blocks, `first(...)` takes the earliest one, and `.text` reads its words. The `-r` flag strips the JSON quotes so that they stay off the receipt.